An app that identifies garden pests uses several Claude API capabilities, and its developer tries to guess from first principles which of them leave anything behind on Anthropic's side once a reply comes back.

The useful question is whether a feature has to store customer prompts or responses to do its job. A feature that doesn't require such storage might be eligible for zero data retention (ZDR). "Might" matters here: the lack of a storage need makes eligibility possible, and Anthropic's feature eligibility table lists what each arrangement actually covers.

For a feature that necessarily requires storage, Anthropic designs for the smallest possible retention footprint and keeps only what is technically necessary for the feature to work. The developer can replace the guesses with two lookups for each capability: the eligibility table, and the feature's own page, which documents what is held.